Jonas administers several Slack workspaces for an engineering company. He wants his tooling to handle the case where a Claude Tag setting traces back to a channel under a different workspace, and to record which channel and workspace that is.

The `anthropic_beta_claude_tag_slack_workspaces` data source in the Anthropic Terraform provider, now in public beta, has a settings level for this in `sources`, called `slack_grid_channel`. It holds a read-only `slack` attribute with Slack's own identifiers for the channel under that other workspace. For `enabled`, the setting for whether Claude is on, there are two Strings:

```
items.sources.enabled.slack_grid_channel.slack.channel_id
items.sources.enabled.slack_grid_channel.slack.workspace_id
```

`channel_id` is Slack's identifier for the channel and starts with `C` or `G`, such as `C0456EFGH`. `workspace_id` is Slack's identifier for the workspace the channel is in and starts with `T`, such as `T0123ABCD`.